After a release, a customer support bot starts missing its prompt cache partway through conversations. The only change was a router that sends `output_config={"effort": "low"}` for greetings and `output_config={"effort": "high"}` for billing disputes, chosen afresh on each Python SDK call to the Claude Messages API. That router is a likely cause. Effort sets how many tokens Claude spends, and the top-level `output_config.effort` covers the entire request. It also influences the rendered prompt, so a different value on a later request can invalidate prefixes cached during earlier turns. The team has two fixes. It can hold the top-level value steady for the whole conversation, or, on a model that supports it, change levels with per-message effort, a `system` message in `messages` that leaves the cache intact.